Limiting the client to the tools of the server that asked for sampling was the reason one follow-up idea for the Model Context Protocol (MCP) was rated safe. In that idea the client, rather than the server, would call those tools in an agentic loop while producing model output. Server-side session context and caching could also remain usable, provided the mcp-session-id was propagated. The idea was left outside the accepted design of the proposal that described it, SEP-1577, Sampling With Tools, created on 2025-09-30.